# Questions and answers: chat views, tags and failed deletions in the Claude Compliance API

These answers concern activities returned by GET `/v1/compliance/activities`, the feed of compliance activities for the authenticated tenant.

**Does `claude_chat_deletion_failed` mean a chat was deleted?**
No. This type, the `ClaudeChatDeletionFailed` object, records that a request to delete a Claude.ai chat conversation failed. The ID in `claude_chat_id`, which looks like "claude_chat_01HX...", belongs to the conversation that the request was aimed at.

**How do I see that someone looked at a conversation?**
Look for `claude_chat_viewed`, recorded when a user viewed a Claude.ai chat conversation. The viewed chat is in `claude_chat_id`.

**Why does a view record have no project?**
The `claude_project_id` field on `claude_chat_viewed` gives the project the chat belongs to, if any. It is optional and nullable, so code has to handle a record where it is missing or null.

**What does a tag change look like?**
A `claude_chat_tags_updated` activity says that the tags on a chat changed: a value was set or changed for some tag keys, or removed for others. This illustration omits the actor and uses placeholders for the key IDs:

```json
{
  "type": "claude_chat_tags_updated",
  "claude_chat_id": "claude_chat_01HX...",
  "set_claude_project_tag_key_ids": ["<tag key ID>"],
  "removed_claude_project_tag_key_ids": ["<another tag key ID>"]
}
```

**Can I tell a newly set tag value from a changed one?**
Both land in `set_claude_project_tag_key_ids`, which lists the tagged IDs of keys whose value on the chat was set or changed. Removals are reported apart, in `removed_claude_project_tag_key_ids`. Each array is optional and holds IDs of tag keys.